Security teams that want to see exactly what Claude does across Excel, PowerPoint, Word and Outlook can receive a stream of prompts, tool calls and document references. That stream goes to the organization's own collector, and an Enterprise admin is the one who sets it up. In Anthropic's Claude for Microsoft 365, the mechanism the admin configures for this purpose is OpenTelemetry.